**The `github:` and hostname prefixes in Claude Approvals**

`github:` marks a login or team as belonging to github.com in a Claude Approvals policy file that is shared across GitHub hosts. A name on another host takes that hostname as its prefix. List each login and team once per host:

```yaml
[github:acme/security, acme.ghe.com:corp/security]
```

Bots other than `bot:claude` and `bot:github-actions` put the host first, as in `github:bot:renovate`. A policy used on a single host needs no prefix on its names.